**Planning question: one team runs `axt-verify`, another maintains its own Access Transparency verifier. When should each act on an ECDSA key replacement?**

Their timing differs. The reference point is the switch date, the day Anthropic starts signing checkpoints of the Access Transparency transparency log (beta) with the new key. Checkpoints are the signed statements that commit to the log's entries.

The `axt-verify` team upgrades on the switch date, which is also when Anthropic publishes the release carrying the new key. A release that does not carry the key in use fails with exit status `1`, and the failure clears after the matching release is run.

The team with a custom verifier acts earlier: it adds the new key's fingerprint and its switch date before that date arrives.